A home brewing controller exposes functions for heating, stirring and draining to Claude. The maker wants one action at a time, and so far her only safeguard is a prompt line pleading "one step only".

The Claude Messages API has a field for this. `disable_parallel_tool_use` lives inside the `tool_choice` object, and setting it to `True` alongside `"type": "auto"` asks for at most one tool call in each turn. In Python:

```python
response = client.messages.create(
    model="claude-opus-5-6",
    max_tokens=1024,
    tools=tools,
    tool_choice={"type": "auto", "disable_parallel_tool_use": True},
    messages=messages,
)
```

Anthropic's `get_weather` example includes this setting on both requests, the first one and the follow-up carrying the `tool_result` (the tool's output). It then reads a single `tool_use` block, Claude's structured call, from the first response. The brewing controller can repeat the setting on each request in the same way.